**Why does `/mcp` say a server is "not configured"?**

*One of my MCP servers shows "not configured" in Claude Code. I expected a config error if something was wrong. What does it mean?*

Look at that server's URL. Claude Code 2.1.208, released July 14, 2026, changed how `/mcp` displays an MCP server that is configured with an empty URL. Such a server used to show as a config error, and from 2.1.208 it showed as "not configured". If you left the URL blank, for example in an entry that you planned to fill in later, this label is the expected result. Open the server's configuration and check whether the URL value is empty.